`Annotations` is a common type in the Model Context Protocol (MCP) 2026-07-28 schema. It carries optional annotations for the client, which can use them to inform how objects are used or displayed. The interface has three fields, and each one is optional: `audience` (an array of `Role`), `priority` (a number), and `lastModified` (a string).

```typescript
interface Annotations {
  audience?: Role[];
  priority?: number;
  lastModified?: string;
}
```